A before-and-after comparison of preserved-thinking repairs holds the API behavior constant and changes only the harness. Picture a Claude API integration on Sonnet 5.5 whose tool list grows when a plugin connects, invalidating later reasoning. The team evaluates it once in that state and once after the fix, and both evaluations set `drop_block` in the eval runner so that invalidated reasoning is dropped rather than failing requests. The three-arm protocol calls the pre-fix run Arm 2 and the post-fix run Arm 3.